**What blocks a plugin's hook configuration**

An HTTP hook without an `https://` URL blocks a plugin in the Claude plugin directory, and so does a hook event or hook type that the hooks reference doesn't list. The file's top level needs a `hooks` object, a `modules` array (used for a mod), or the two together. JSON that isn't valid also blocks, under the report title **hooks.json is invalid**. All of these checks concern one file in the plugin, `hooks/hooks.json`.